# Tabletop exercise: a deploy turns off prompt caching

**Scenario.** A coding agent on the Claude API ships a change that stops using prompt caching, the feature that bills repeated prompt content as a cache read. The team must estimate the exposure.

**Step 1: define the ratio.** Anthropic's caching factor answers this kind of question. Anthropic re-priced the recorded token counts of Claude Opus 5.5 and Claude Sonnet 5.5 runs on 478 SWE-bench Pro problems. The numerator charges every input token at the input price and leaves output tokens alone. The denominator is the cost as a customer's organization is metered, with each task's first request priced as a cache write.

**Step 2: find the row for the agent's model and effort level.**

| Model | Effort | Factor |
| --- | --- | --- |
| Claude Opus 5.5 | `low` | 2.4 |
| Claude Opus 5.5 | `medium` | 3.3 |
| Claude Opus 5.5 | `high` | 3.8 |
| Claude Opus 5.5 | `xhigh` (one run) | 5.4 |
| Claude Sonnet 5.5, reads at $0.10 USD per million tokens | `medium` | 2.4 |
| Claude Sonnet 5.5, reads at $0.10 USD | `high` | 3.1 |
| Claude Sonnet 5.5, reads at $0.20 USD | `high` | 2.8 |

**Step 3: confirm the cache-read price in the estimate.** Claude Sonnet 5.5 launched with cache reads at $0.20 USD per million tokens, so it has two rows at `high`. Cache reads are its only price difference from Claude Sonnet 5, at half the cost.

**Step 4: list upgrade savings that depended on cache reads.** Claude Opus 5.5's token prices fell relative to Claude Opus 5, most steeply for cache reads. A cheaper cache read also explains most of Claude Fable 5.1's saving in Anthropic's SWE-bench Pro upgrade comparison.

These factors describe benchmark runs, so the team should repeat the calculation on its own token counts.